**Which headers can accompany a user profile deletion**

A request that deletes a user profile through the Claude API can carry a version string, a list of beta values and a workspace ID string, and the endpoint's header list treats each one as optional. The version string goes in `anthropic-version`. The list, an array of `AnthropicBeta`, goes in `anthropic-beta`. The workspace ID goes in `anthropic-workspace-id`. Together they make up the documented headers of the beta endpoint Delete User Profile, `DELETE /v1/user_profiles/{user_profile_id}`.